A fix that spans several files is hard for an inline code assistant, whose view stops at the current file. A request like "fix the authentication bug" can involve locating the relevant files, reading more than one for context, editing them in a coordinated way, testing the result, and committing when the user requests a commit. Claude Code performs these steps because its view covers the entire project.